A startup founder planning a research assistant has to decide how much of the machinery her two engineers should build and how much to hand off. Building with Claude tools, which are functions you expose for Claude to request, offers a spectrum of delegation. At one end, her engineers run the loop by hand: they watch for `stop_reason: "tool_use"`, execute the function and return a tool result. In the middle, they delegate the loop to the tool runner, available in beta in the Claude SDKs for TypeScript, Python, Ruby, C#, Go, Java and PHP; they define each tool once and the runner manages the exchange. At the far end sit managed agents, which delegate the whole agent to Anthropic. If she wants to hand off only the loop, the tool runner fits. If she wants to hand off the entire agent, managed agents are the option.